**Q: `sandbox_path` resource on a Bedrock Managed Agents session: what is it, and what comes back?**

A `sandbox_path` resource (`BetaManagedAgentsSandboxPathResource`) points at a folder or file that the session's sandbox already holds. Nothing is mounted for it, the path is not checked to exist, and the session's agent must have the `read` tool enabled.

In the session response on Amazon Bedrock (beta), the entry in `resources` has `type: "sandbox_path"` and returns `path`, the absolute path of the folder or file. It also returns the boolean `is_output`, plus `description` (what the path holds) and `instructions` (how the agent should use it), each null if unset. The remaining fields are `id`, `created_at` and `updated_at`.